On too old a model, Claude Code drops back to its default permission mode, according to the CLAUDE.md of the anthropics/claude-agent-sdk-python repository. That matters for the repository's GitHub Actions steps that pass `--permission-mode auto`, the flag under which a tool call needing permission and not covered by the allowed tools must pass Claude Code's safety review. Those steps are therefore told to run on `claude-opus-4-6` or a newer model.